Zero data retention (ZDR) eligibility does not extend to Claude Managed Agents, which is in beta. The single exception is self-hosted Managed Agents under Legacy ZDR. Managed Agents sessions are stateful resources, and a session's transcript persists until you delete it, so removing a transcript is an action that you take yourself.